**Q: I pushed a new skill to our GitHub repo while a Claude Managed Agents session was running. I figured it would sync after a minute or two, but nothing. How long should I wait?**

Waiting won't help. The scan of the repository's root `.claude/skills/` directory happens a single time, at session start, and the result is persisted for that session. A skill pushed later has no effect on the session already running.

Create a new session against the repository and it will see the skill. Discovery follows the checked-out ref, so check that the `checkout` of the `github_repository` resource points at a branch or commit containing it. This applies on Anthropic-hosted (`anthropic_cloud`) environments, the only ones that discover repository skills, in the `managed-agents-2026-04-01` beta.